Two developers at a design-tools company submitted changes to the Model Context Protocol (MCP) specification in the same week. One proposal is moving through review, the other is still waiting, and its author fears it has been quietly turned down.

The MCP roadmap, updated 2026-11-16, offers a possible explanation. Specification Enhancement Proposals (SEPs) that fall within its priority areas, such as Agentic Messaging Primitives or HTTP-Native Transport Unification and Hardening, get expedited review and have the best chance of acceptance. Maintainer review time is scarce, and it is spent on those areas first. A SEP outside them is not rejected automatically, but it faces a longer queue and a higher bar for justification. The waiting author should check whether the proposal belongs to a priority area and, if it doesn't, expect the wait and strengthen the justification.